A farming cooperative adds a second tool for Claude under the name `soil_reports`, and each request to it fails at the secure handshake.

The cooperative uses an MCP tunnel in Claude Enterprise, where a route's name matches the subdomain of the connector URL. The proxy repeats `tls handshake failed` for every request, so Anthropic is rejecting its certificate. The name is the cause: a wildcard certificate doesn't cover an underscore. The repair has three steps:

1. Rename the route with hyphens, as `soil-reports`.
2. Apply the change.
3. Add the connector with the new URL, because the connector URL changes along with the name.

On Docker Compose, the name must also be under `servers` in `config/tunnel-client.yaml`. With a research preview tunnel, these steps apply only on release 3.0.0 or later.